Marta, a backend engineer at a bike rental shop, wants Claude to answer customer questions using live data from her own functions. While sketching the server logic on a whiteboard, she is unsure who calls what and in which order.

Claude's tool use, in which Claude requests a function and her server runs it, has a standard five-step flow:

1. Her server sends Claude the question along with the available tool schemas, which describe the functionality exposed to Claude.
2. Claude analyzes the request and decides it needs a tool.
3. Claude responds with a tool use request containing the tool name and required inputs.
4. Her server executes the tool function and gets its result.
5. Her server sends the tool result back to Claude.

Steps 1, 4 and 5 are Marta's code. Steps 2 and 3 belong to Claude.